The 1-hour cache duration is a prompt caching option on the Claude API that suits work involving long thinking. A task in which Claude reasons at length can run past the lifetime of the 5-minute cache, so a following request may not get a hit. With the 1-hour duration, cache hits are kept across such tasks.